**A transcript has a message newer than the list's last-activity time. How?**

*I listed local sessions, then pulled messages.*

That is expected in the Claude Enterprise Compliance API. For a local session (one run on a user's machine), `updated_at` is the UTC time of its last call, but the list endpoint gives it as a lower bound. It can momentarily trail the true last activity when the session is still active at a page boundary or at the upper end of a `created_at` window.

Retrieving the session itself, or its messages, always reflects the exact latest retained call. For a sync job, this makes a periodic reconciliation pass over an older window more thorough than widening the overlap between `updated_at.gte` polls.